`StopFailureHookInput` is the TypeScript Agent SDK input type for the `StopFailure` hook event, a separate event from `Stop`. Its required `error` field has the type `SDKAssistantMessageError`. Two optional strings can accompany it, `error_details` and `last_assistant_message`. Like every hook input, it extends `BaseHookInput`, which contributes fields such as `session_id`, `transcript_path` and `cwd`.

```typescript
type StopFailureHookInput = BaseHookInput & {
  hook_event_name: "StopFailure";
  error: SDKAssistantMessageError;
  error_details?: string;
  last_assistant_message?: string;
};
```